`CLAUDE_CODE_SYNC_PLUGIN_INSTALL=1` makes a Claude Code `-p` or CI run wait for plugin installation to finish before it sends its first query. Without the variable, marketplaces (plugin catalogs) and plugins install in the background in these runs, which means the first turn may not have a plugin yet.

```bash
CLAUDE_CODE_SYNC_PLUGIN_INSTALL=1 claude -p "Format the changed files"
```